**Five criteria for a written case recommendation**

Is the analysis rigorous? Is the argument logically structured? Does it use the data well, show strategic insight, and propose something that can be implemented in practice? Claude says it will look for these five qualities when a learner shares a written recommendation in the consulting case example on Claude Academy. The recommendation does not need polish first, since Claude invites even a rough version. Claude describes this review as senior partner-level feedback.